A QA analyst has set up the example from Anthropic's single agent loop kit and only wants to confirm that the pieces connect. She has no wish to pay for model calls just to see whether it runs from start to finish.

The kit offers an offline mode for this. The model is chosen through `KIT_MODEL`, and one value runs the example without calling a real model:

```
KIT_MODEL=fake
```

This is meant for plumbing checks, confirming that the parts are wired together. The run still produces scores, and the kit's CLAUDE.md is blunt about them: "Its scores mean nothing." She should not paste those numbers into a report or use them to decide whether a subagent can be removed. Real scores need a real model, and such a run spends money.